**A weekly headcount that grew a cleanup step**

Every Friday, a script at a beekeeping-supply shop counts the agents, runs, setups and stored-login containers behind its hive-care assistant. It worked until a developer added a step that puts stale items away. That step now returns HTTP 403.

The shop uses Claude Models on Google Cloud (Anthropic managed), where Google Cloud IAM checks one permission for each API route. The script holds `roles/claude.viewer`, which has only the read-only permissions on these four resources:

- `agents.get` and `agents.list`
- `sessions.get` and `sessions.list`
- `environments.get` and `environments.list`
- `vaults.get` and `vaults.list`

Counting fits within those eight. Putting items away needs permissions such as `agents.archive` or `sessions.archive`, and every permission on these resources other than `get` and `list` belongs to `roles/claude.user` and `roles/claude.admin`. Granting `roles/claude.user` on the Google Cloud project lets the new step run.